**Running summaries every 5 minutes from Zoom RTMS transcripts**

Every 5 minutes, the Zoom plugin's RTMS summarization example asks for the key points, decisions and action items in everything said so far. The whole collected transcript goes out as the user message each time, and a tick with no collected transcripts makes no request. The request uses `model: "gpt-4"` through `openai.chat.completions.create`, and the schedule comes from JavaScript's `setInterval` with a delay of `5 * 60 * 1000` milliseconds.

```javascript
summaryInterval = setInterval(async () => {
  if (transcripts.length === 0) return;
  // openai.chat.completions.create with model: "gpt-4"
}, 5 * 60 * 1000);
```